**My understanding is that once an audit is done, the Google Ads Optimizer plugin has a separate skill for turning it into a plan someone can review. Correct?**

That's right. In the Google Ads Optimizer plugin by Automations.app, available in the Claude marketplace, the skill for that step is google-ads-action-plan. It takes a Google Ads audit and turns it into an optimization plan that is prioritized and ready for review. The plan comes with evidence, owners and guardrails. Running the audit is the job of a different skill in the same plugin, google-ads-audit, while google-ads-action-plan handles the conversion of an audit into a plan.